Claude Code is an AI coding agent from Anthropic. It reads a developer's actual codebase and works through real tasks end-to-end, including debugging, refactors, tests and PRs (pull requests). It is neither autocomplete nor a chat window: Claude Code edits files and runs the developer's commands as part of the work. Before doing anything risky, it asks for permission.